A client that sends non-streaming Messages requests with `max_tokens` over 21,333, and never raises the `AnthropicError` that normally blocks them, has had the Anthropic TypeScript SDK's long-request check disabled. The risk remains, because a network that drops idle connections can leave such a request failed or timed out without a response. The cause is a `timeout` value of any size, set per request or on the client. Rely on it deliberately only after streaming and a smaller `max_tokens` are both ruled out.

```typescript
const client = new Anthropic({
  timeout: 60 * 1000 // any value disables the check
});
```